"What does `fare_rules.js` do on weekends?" a developer at a ferry operator asks her coding agent. The reply sounds plausible, but the agent's log shows that it never opened the file.

Anthropic offers a sample prompt for reducing hallucinations in agentic coding with current Claude models (Claude 4.6 and later, and Claude Haiku 4.5). It sits inside `<investigate_before_answering>` tags:

```text
<investigate_before_answering>
Never speculate about code you have not opened. If the user references a specific file,
you MUST read the file before answering. Make sure to investigate and read relevant
files BEFORE answering questions about the codebase. Never make any claims about code
before investigating unless you are certain of the correct answer - give grounded and
hallucination-free answers.
</investigate_before_answering>
```

With this block in the prompt, a named file has to be read first, and broader codebase questions call for reading the relevant files before any answer.